**An empty value is not a passing grade**

A trainee inspector studies a sample entry and sees nothing recorded under whether the earlier fix worked. He asks whether blank means that everything was fine.

It does not. The quality register record contract in the claude-for-manufacturing plugin includes a worked example, sample data showing one row after the `ncr-writeup` skill and then the `root-cause-capa` skill have run. Three of its lines are:

```yaml
recurrence: first_occurrence
prior_ncr_refs: []
previous_fix_held: null
```

The contract's note on `previous_fix_held: null` explains: "there was no prior record, so there is no fix to have held. That is not the same as `true`." The trainee should read null here as the absence of an earlier fix, which says nothing about one having succeeded.